**Migration guide: from polling the Compliance API to pushed transcripts**

A Claude Enterprise organization that collects transcripts by polling the Compliance API has a push-based alternative. Inference hooks, which only Claude Enterprise organizations can use, deliver a signed `POST` with the conversation transcript to your own HTTPS server for each governed request. That server normally allows or denies the request, but nothing obliges it to police anything. It can allow everything and keep a real-time copy.

**Step 1: make the verdict constant.** The handler returns the same body with a 200 status, whatever the transcript contains:

```json
{"action": "allow"}
```

**Step 2: move storage behind the response.** Read the request body (the frame), send the verdict, and only then write the frame to your archive. Enforcement adds your server's round trip to the latency of every governed request, so answering before you persist keeps that round trip out of the user's critical path. It also keeps storage time from counting against the verdict timeout, which defaults to 5,000ms for prompt and tool call frames.

**Step 3: verify signatures.** A bare always-allow handler accepts unsigned requests too. Add signature verification before you enforce.

**Step 4: connect it.** Expose the server at a public `https://` URL on port 443, and have your administrator set it as the endpoint and run **Test connection**, which reports the allow verdict.

One behavior matters for an archive: sustained webhook failures attributable to your server, such as timeouts or non-200 statuses, trip a circuit breaker. While it is tripped, Anthropic stops sending requests to your server apart from recovery test prompts, which carry no user content.